Yuki's integration tests take several minutes. Last time she pushed her Claude Code session to the background with `←` mid-run, the test command stopped and Claude started it over. She wants to avoid losing that progress again.

When a session moves to the background with `←` (which opens agent view, in research preview), a shell command Claude is running in the foreground stops, and Claude may run it again in the background session. There is a window to prevent this. After `←`, Claude Code waits for a running tool before moving the session. While it's still waiting, Yuki presses `Ctrl+B` to turn the tests into a background command, and they keep running.

Subagents have a related catch: foreground subagents restart from the beginning if she presses `←` again while they're running.